**Building AI applications that adapt as context changes**

An AI application stays responsive when it learns of changes on its connected servers as they happen and adjusts to the new context. For applications that use the Model Context Protocol (MCP), such as an MCP host with one client per server, this adaptability is described as real-time collaboration. The mechanism that enables it is the MCP notification system, in which servers inform subscribed clients of changes without waiting to be polled. As of protocol version 2026-07-28, clients must opt in, and some notifications may fail to arrive.